On Claude Platform, the maintenance role is what Anthropic uses to delete objects under `slab/` and `media/` in a customer-owned Amazon S3 bucket for Enterprise Frontier Safeguards (EFS, in beta). The bucket keeps versions, so a delete from this role leaves the old version in place and only adds a delete marker. The lifecycle rules finish the job: they permanently delete the old version 3 days later at the earliest, then remove the marker.